A freelance developer named Tomás is preparing a quote for an online bookshop that uses Mixpanel. He plans to give his AI coding agent skills for the shop's analytics work, and before pricing the setup he has one question: is there a single required way to pair those skills with Mixpanel, or does he have a choice?

He has a choice of two. According to its listing in the Claude marketplace, the Mixpanel plugin "Works with the Mixpanel MCP server or the mixpanel-headless SDK." The word "or" makes them alternatives, so Tomás can plan around either the Mixpanel MCP server or the SDK, a software development kit, named mixpanel-headless.

The plugin itself, marked "Anthropic verified", supplies Mixpanel skills for AI coding agents in analytics, dashboards, experiments, lexicon, and tracking implementation. Tomás asks the shop which of the two options it prefers and writes that one into his quote.